**Someone told me the FactSet tools for Claude go into M&A, private equity and ownership too. True?**

True, judging by the tool names. FactSet AI-Ready Data is a listing in the Claude marketplace that connects FactSet's financial data and analytics to Claude, and its tools include FactSet_MergersAcquisitions, FactSet_PrivateEquityVC and FactSet_Ownership. Three more names in neighboring territory are FactSet_PrivateCompany, FactSet_DebtCapitalStructure and FactSet_CorporateActivismGovernance. Those six are part of the 24 tools that the listing names, alongside others such as FactSet_GlobalPrices and FactSet_Fundamentals. The listing presents FactSet AI-Ready Data as a way to enhance financial analysis, earnings estimates and investment research.